**New gateway sign-ins refused after a managed settings change**

If a machine running Claude Code v2.1.268 or later starts refusing new sign-ins to a self-hosted Claude apps gateway after a managed settings update, inspect the declared public network blocks. One rule-breaking entry is enough to cause the refusal, and so is a value that isn't a list of strings; the type error also shows up in Claude Code's report of invalid managed settings. Testing on a single machine before rollout catches both mistakes in `gatewayInternalNetworks`.